Only one implementation on GitHub was found to send standalone server-to-client requests in the Model Context Protocol (MCP), and the author of the proposal restricting them owned it. The common usage, in which a server performs sampling or elicitation while it executes a tool, reads a resource or handles a prompt, was left fully supported. On these grounds, banning the standalone pattern was expected to have little or no effect on existing implementations. That assessment belongs to SEP-2260, created on 2026-02-16 and since moved to Final status.